**Telling "All folders", "No folders" and a real list apart**

Claude Desktop keeps a Mac and Linux folder list separate from a Windows list, and the Compliance API describes each with a boolean and a count. "All folders" shows up as a true boolean with the count null or absent, a pairing that occurs in no other case. A false boolean means the list applies, and a count of 0 marks "No folders". The booleans, `mac_and_linux_all_folders` and `windows_all_folders`, are always set. The counts are `mac_and_linux_folder_count` and `windows_folder_count`. All four belong to the always-set `current_value` of `claude_desktop_allowed_folders_changed`.